A prompt asking Claude for an investment memo should state three things: the company under evaluation, the metrics that drive the investment decision, and the deliverable format. Claude Academy's example prompt shows the pattern. It names a platform for each data pull (Daloopa for revenue, operating margins and free cash flow, Kensho for competitors and customers), lists analyses such as free cash flow conversion and competitor benchmarking, and lists the Word memo's sections, from executive summary to key risks. The workflow uses capabilities available to Claude Enterprise customers, and the data connectors may require provider subscriptions or licenses.